**Workspace routes to IAM actions?**

*Claude Platform on AWS. Need the action name for each `/v1/organizations/workspaces` endpoint. Any scoping surprises?*

There are five actions, each carrying the `aws-external-anthropic` service prefix.

On the collection path `/v1/organizations/workspaces`, `POST` needs `CreateWorkspace` and `GET` needs `ListWorkspaces`. On a single workspace, `/v1/organizations/workspaces/{id}`, `GET` needs `GetWorkspace` and `POST` needs `UpdateWorkspace`. Archiving is a separate call, `POST /v1/organizations/workspaces/{id}/archive`, authorized by `ArchiveWorkspace`.

The one to watch is `ListWorkspaces`, which is account-scoped. Grant it with `Resource: "*"` and not with a workspace ARN.